**My dashboard shows the agent's `status.type` as `pausing`. False alarm, so can I fire the unpause call right now? Self-hosted Claude Managed Agents.**

Hold off until `status.type` reads `paused`. If you unpause earlier, a worker can run an open tool call without any message from your client, or the agent can answer an earlier message.

Once it is `paused`, post to `/v1/agents/{agent_id}/unpause` on your own server, with the server API key and the beta header:

```bash
curl "$ANTHROPIC_BASE_URL/v1/agents/agent_local_011CYm1BLqPXpQRk5khsSXrs/unpause" \
  -sS \
  --fail-with-body \
  -X POST \
  -H "x-api-key: $ANTHROPIC_API_KEY" \
  -H "anthropic-version: 2026-10-21" \
  -H "anthropic-beta: managed-agents-2026-04-01"
```

The body that comes back is the agent, and its `status.type` is `active`. With a single sign-on token, replace the `x-api-key` header with `Authorization: Bearer $ANTHROPIC_AUTH_TOKEN`.